An internal assistant for a DevOps team should run shell commands, edit config files, keep notes between sessions and operate a legacy desktop console. Someone also asked whether it could search the web for error messages. Everything runs on Claude through Amazon Bedrock's `bedrock-runtime` endpoint.

Tool use is supported on this endpoint, and four of those goals match supported tools: the Bash tool for shell commands, the Text editor tool for files, the Memory tool for notes and the Computer use tool for the console.

The web lookup is different. Server-side tools are not supported on `bedrock-runtime`, and that group consists of code execution, web search, web fetch and advisor. The developer should leave those four out of the design. If web lookup matters, the team can supply its own search function through ordinary tool use.